A graduate student, Lin, wants to practise building an assistant that looks things up before answering. She has no document collection of her own and has started downloading papers and cutting them into pieces by hand.

The Claude Cookbook tutorial "Claude RAG agents with LangChain v1", published on March 14, 2024, saves her that work. It starts from the point that the first thing a RAG (retrieval-augmented generation) agent needs is somewhere to pull knowledge from. For its Claude-based agent it uses v2 of the AI ArXiv dataset, available on Hugging Face Datasets. Two versions exist. The tutorial uses `jamescalam/ai-arxiv2-chunks`, the prechunked one, in which the paper text is already divided into pieces. The raw version is `jamescalam/ai-arxiv2`. To match the tutorial, Lin loads the prechunked version in Python:

```python
from datasets import load_dataset
dataset = load_dataset("jamescalam/ai-arxiv2-chunks", split="train[:20000]")
```